A member's chat and Cowork tokens can be missing from the `chat` and `cowork` rows of a per-product usage report. That happens when the member has turned on Chat and Cowork unified, which brings Cowork's features into claude.ai chat. The Claude API's beta Get Token Usage By Dimension endpoint (`GET /v1/organizations/analytics/usage`) then files that usage under the product value `chat_cowork_unified`. Filtering by this value works only where Chat and Cowork unified is available.